`tool_use`, `result` and `error` are WebSocket messages through which the server of Simple Chat App, a Claude Agent SDK demo in the GitHub repository anthropics/claude-agent-sdk-demos, reports agent activity to the client:

```
{ type: "tool_use", toolName: string, toolInput: {...} }
{ type: "result", success: boolean }
{ type: "error", error: string }
```

`tool_use` indicates that a tool is being used and includes its name and input. `result` signals that a query is complete, with a `success` boolean. `error` reports that an error occurred.